**Are Claude's box values percentages or pixels?**

*I treated the numbers from Claude Opus 5.6 as fractions of my 3840x2160 photo. Then I tried raw pixels, and the boxes were still off.*

They are absolute pixel coordinates, but measured on the image Claude processes after resizing. Claude Opus 5.6 is in the high-resolution tier, which downsizes 3840x2160 px to 2576x1449 px, so points and bounding boxes refer to that smaller version.

Either resize the image yourself before sending it, or rescale the returned coordinates to match the original. To catch the mismatch early, mark the image block with `"oversized_image": "error"`, and an oversized image is rejected with an error instead of being resized. That matters for coordinate workflows. Coordinates remain approximate, so verify them before relying on them.